**From a defined tool to a registered one (TypeScript Claude Agent SDK)**

Defining a custom tool with `tool()` is the first step, and registering it with Claude is the second. The `query` function receives servers, so the tool is first placed inside an MCP server that runs in the application's own process. That server is created by calling `createSdkMcpServer` with a name, a version and the list of tools, and then handed to `query`.

```typescript
const converterServer = createSdkMcpServer({
  name: "converter",
  version: "1.0.0",
  tools: [convert] // built earlier with tool()
});

// options for query():
const options = { mcpServers: { converter: converterServer } };
```